`server-side-fallback-2026-07-01` enables either form of server-side `fallbacks`: the `"default"` value or the array form. A second beta, `server-side-fallback-2026-06-01`, is listed for the array form only, so `"default"` pairs with the 07-01 value. Server-side `fallbacks` is confirmed on just one platform, the first-party Claude API, where it is in beta. Amazon Bedrock, Vertex AI and Microsoft Foundry do not support it, and Claude Platform on AWS is unconfirmed.